**`ant beta:vaults:credentials create` and its stdin body**

`ant beta:vaults:credentials create` is the command in Anthropic's `ant` CLI that creates a credential under vaults, a beta Claude API resource. Its required `auth` field holds a secret, which changes how the body should be supplied. Avoid a here-string (`<<<"$body"`), since it can write the body to a temp file. Pipe the variable with `printf`:

```sh
printf '%s' "$body" | ant beta:vaults:credentials create ...
```

`ant` can miss piped stdin that hasn't arrived within 10 ms. Here a miss is safe: the command stops and sends nothing.